Priya maintains the backend of a recipe app, and her error handler treats every HTTP 400 from Claude alike: it logs "bad request" and gives up. She wants to tell an oversized photo apart from a failed download.

The Claude API's Create a Message endpoint, `POST /v1/messages`, supplies a specific code for such cases. The code is the value of `error.details.error_code` in the response body. An oversized image produces a body that includes this excerpt:

```json
{"error": {"details": {"error_code": "image_dimensions_too_large"}}}
```

Priya can branch on that value, since many different codes share status 400, including `image_dimensions_too_large` and `media_download_failed`. Her handler still needs a fallback branch, because this endpoint, like any method of the Claude API, can also return the general HTTP errors.